**Q: Custom `tunnel-gateway` and `tunnel-client` images for our forward proxy are built and pushed. What's the checklist before deploying the Claude Enterprise MCP tunnel with Helm?**

A: There are four items:

1. In `values.yaml`, set `repository` and `digest` under `gateway.image` for `tunnel-gateway`, which is the tunnel stack's proxy.
2. Set the same two keys under `tunnel.client.image` for `tunnel-client`. In both cases, reuse the `gateway` and `tunnel` keys that the file already has.
3. List a pull Secret under `imagePullSecrets`, and create that Secret before you deploy.
4. When you render the chart, check that the images show your digests.

If you built just one of the images, point only that image's key at it. Images built on a release different from the one you verified must be built again on the verified release.